**Our developers open `/login` in Claude Code, land on a gateway screen, and it just tells them to contact IT. There's nowhere to type our gateway address. What did I miss?**

The Cloud gateway screen has no URL field by design. Claude Code takes the address from a setting called `forceLoginGatewayUrl`, which names the gateway that this screen connects to. While the key is unset, all the screen can do is refer people to their IT administrator.

Add it to a managed source such as `managed-settings.json`:

```json
{
  "forceLoginGatewayUrl": "https://claude-gateway.example.com"
}
```

Once the key is in place, the screen displays your gateway URL, and pressing Enter starts the connection. Nobody has to know or type the address of your organization's cloud gateway.